# Comparison: one secret store block, three clouds

A company that runs self-hosted Claude Managed Agents servers on AWS, Google Cloud and Azure cannot copy one `secret_store` block among them. `secret_store.type` (`CMA_SECRET_STORE__TYPE`) selects the secret manager that holds vault credentials. It has no default, and a server without it keeps vault credentials in its database. Once a type is chosen, `secret_store.prefix` (`CMA_SECRET_STORE__PREFIX`) becomes mandatory. The prefix begins the name of every secret that the server creates, and its permitted last character depends on the store.

| Type | Prefix ends with | Store's own required setting | Variable |
| --- | --- | --- | --- |
| `aws_secrets_manager` | `/` | `secret_store.region` | `CMA_SECRET_STORE__REGION` |
| `gcp_secret_manager` | `-` or `_` | `secret_store.project` | `CMA_SECRET_STORE__PROJECT` |
| `azure_key_vault` | `-` | `secret_store.vault_url` | `CMA_SECRET_STORE__VAULT_URL` |

The AWS server names the Region that holds the secrets:

```yaml
secret_store:
  type: aws_secrets_manager
  prefix: agents/prod/
  region: eu-west-1
```

The Google Cloud server gives the ID of the project that holds them:

```yaml
secret_store:
  type: gcp_secret_manager
  prefix: agents_prod_
  project: example-agents
```

The Azure server gives the key vault's URL:

```yaml
secret_store:
  type: azure_key_vault
  prefix: agents-prod-
  vault_url: https://my-vault.vault.azure.net
```

A trailing hyphen is valid on both Google Cloud and Azure, while an underscore suits Google Cloud alone. `region`, `project` and `vault_url` each apply only to their own store. The fourth type, `hashicorp_vault`, shares the AWS rule that the prefix ends with `/`, and it has a separate group of connection and login settings.